**Machine-wide delivery of the Claude for Government bootstrap address**

Machine-wide device management is the delivery method that stops Claude Desktop's **Apply settings from your organization?** prompt across a fleet. The bootstrap address, set with the `bootstrapUrl` key, tells the app where to reach Claude for Government. Entering it in the app or setting it per user, for example under `HKEY_CURRENT_USER`, brings up the prompt until the user clicks **Allow**. A management system such as Intune, Configuration Manager, or Jamf can push the address as a configuration profile.